**Allowed content for `scope` and `aud_tenant`**

For workload authorization grants, a beta feature of Claude Managed Agents, `scope` (`Scope` in C# and Go) accepts OAuth scope values separated by spaces, with one exclusion: scopes that Anthropic reserves can't be used. `aud_tenant`, which names your account on the authorization server, is stricter about characters and takes printable ASCII with no spaces. An `auth` object for a `wag` credential that satisfies both rules looks like this:

```json
{
  "type": "wag",
  "mcp_server_url": "https://mcp.example.com/mcp",
  "scope": "tickets:read",
  "aud_tenant": "acme-prod"
}
```